Whether a document gets reproduced in a social studies lesson depends on its kind under the `k12-lesson-plan-creation` skill (anthropics/k12-teacher-skills). Copyrighted text, political cartoons, photographs and images are only named, both in Materials and in the phase using them. Government documents and pre-1929 texts count as public domain and appear as `source_card` excerpts. These rules govern the two-item "Source set", which gives title, author, date and archive plus a one-sentence reason for each item, and ends with a sentence on how the two contrast or pull against each other.